A connection to a brand-new organization can be approved and still not accept billed requests. This happens when the approver's account had no Claude Platform organization, so they created one in the Claude Console through the **Set up Claude Platform** option and returned to finish approving. The organization also needs billing set up. Before that is done, Linked billing, a beta on the Claude API, answers requests billed to the organization with `user_profile_not_billable`.